Sessions at an online publisher were dying after one minute, so Beatriz, the DevOps lead, lengthened a time limit. Now they die later, at the new limit, and she is tempted to lengthen it again.

The limit she raised is `--hook-timeout` in a Claude Code self-hosted environment (public beta on Team and Enterprise plans). It bounds the `spawn-runner` hook, the executable that the orchestrator runs to start a session runner on demand, and its default is 60 seconds. Her hook starts the runner on the orchestrator's host and waits for it, so at the timeout the orchestrator stops the hook and the processes under it. Raising `--hook-timeout` only makes the runner stop later. The real fix is to change the hook so that it submits the runner to her platform and exits 0 without waiting for it.